**Reference: the tools in Rampify's Claude listing**

Rampify is a Claude marketplace plugin for SEO (search engine optimization) and AI search visibility, covering site audits, keyword research, Search Console insights and fix-ready specs for a codebase. It is meant especially for sites built in code rather than run through a CMS (content management system), and it addresses both Google search and AI search. The tools in its listing include the following, grouped here by name.

**Crawling and deriving:** `crawl_site`, `derive_keyword_clusters`.

**Generating:** `generate_meta`, `generate_schema`, `generate_description`. The listing says Rampify generates title tags, meta descriptions and JSON-LD schema (structured data markup), validated against length and keyword rules. It also audits a page's content against the keywords that the page targets.

**Creating:** `create_campaign`, `create_content_spec`, `create_feature_spec`, `create_keyword_cluster`, `create_product`, `create_project`, `create_spec_criterion`, `create_spec_task`, `create_tracked_link`.

**Deleting:** `delete_keyword_cluster`, `delete_product`, `delete_spec_criterion`, `delete_spec_task`.

**Discovery:** six tools begin with `discovery_`. Discovery is Rampify's name for its research into whether a business comes up when Claude answers the questions a buyer would ask. Four of these tools have "submit" in their names:

- `discovery_submit_prompts`
- `discovery_submit_subagent_results`
- `discovery_submit_clarify_answers`
- `discovery_submit_profile_enrichment`

The other two have "record" in their names:

- `discovery_record_filed_spec`
- `discovery_record_keywords_derived`